**Q: Huh, I logged in to a site during a task, then opened a Code session in Claude Desktop 3P and was already logged in there. I thought Code wiped its cookies whenever the app quit?**

That was the default before version 20.10192.0. In Claude Desktop on third-party (3P) 20.10192.0 or later, **Keep cookies** in the built-in browser pane's menu is **Shared** by default for Code sessions. With **Shared**, Code sessions use the same saved sign-ins and cookies as tasks and keep them after the app quits. Signing in to a website in a task signs you in there in Code too, and the other way round.

The exception is a HIPAA-ready organization on the Enterprise Admin Console, where the default is **Until quit**.